**Minimal text editor tool definition for Claude 4 and later**

The definition of the Claude API text editor tool, for Claude 4 and later models, has two required parts, a type and a name:

```json
{"type": "text_editor_20250728", "name": "str_replace_based_edit_tool"}
```

This object goes in the `tools` list of a Messages API request. It carries no input schema. The tool is schema-less, meaning that the description of its inputs is already built into Claude's model. An optional `max_characters` parameter, compatible only with `text_editor_20250728` and later versions, controls truncation when viewing large files.